**Our Managed Agents workflow job runs overnight with nobody watching. Simplest fix for confirmation prompts is auto-approving them all, agreed?**

Don't do that, because allowing every call turns `always_ask` into always allow. When no one is there to confirm, deny.

You do need to answer somehow. In Claude Managed Agents (beta), the basic loop that follows dynamic workflow runs skips tool calls whose `evaluated_permission` is `ask`. Those calls have paused for confirmation, under `always_ask` or under `auto` with no determination, and they wait indefinitely until your client responds. Add a branch covering each `agent.tool_use`, `agent.mcp_tool_use` or `agent.custom_tool_use` event with that value, and have it deny whenever the job is unattended.